`agent_proxy_hook_missing` appears when Claude Code's self-hosted Agent Proxy starts and finds no `request` file in the hooks folder, or finds no hooks folder at all. The proxy doesn't stop in this case: it runs without a request hook. To fix it, install the hook and read it, then restart the proxy.